**I'm building alerts on top of the Claude Admin API's bucket status for customer-owned storage. Is `status.healthy == false` the only condition worth paging on?**

Add a staleness alert on `status.last_checked_at` as well. Anthropic checks the bucket once a day, and when that check reaches no result, the timestamp stops moving while `status.healthy` keeps whatever value it had before. A bucket can therefore read `true` on the strength of an old check.

Organization webhooks (beta, Claude API) may not help in that state either: you might miss both `external_storage.failed` and `external_storage.recovered` until a check reaches a result again. When the staleness alert fires, look at the IAM roles that give Anthropic access to the bucket, because a removed or changed role can cause it.